Dana runs sales operations for a wholesale kitchenware brand with a Shopify store and a dozen field salespeople. Her week fills up with questions about who covers which account, who belongs to which team, and what each person has earned. The brand already keeps all of this in Velocity, a Shopify app, and she would like to handle it while working with Claude.

Velocity for Shopify, a plugin listed in the Claude marketplace, covers that work. According to its listing, it manages four things in Velocity for a Shopify store: sales reps, teams, customer ownership and commissions. Those four areas line up with Dana's questions about people, team membership, accounts and earnings. To get the plugin, she opens the Velocity for Shopify page in the Claude marketplace and selects "Add to Claude".